# Code Review Checklist for a Claude Beta Messages API Integration

Use these checks when reviewing code that builds or reads objects from the Claude API's beta Messages endpoint. Each targets a field whose optional status or exact spelling is easy to get wrong.

**MCP server tool configuration**
- Confirm that `allowed_tools` in `BetaRequestMCPServerToolConfiguration` is modeled as an array of strings and `enabled` as a boolean.
- Confirm that the code tolerates either field being omitted or null, since both are optional and nullable.

**Tool input schemas**
- `BetaResponseToolInputSchema` is the JSON schema (draft 2020-12) that sets the shape of the `input` a tool accepts and the model will produce. Check that its `type` is `"object"`.
- Do not assume that `properties` (a map) or `required` (an array of strings) is present. This minimal object fits the type:

```json
{"type": "object"}
```

**Compaction prompts**
- `BetaSummarizeCompaction`, the type that compacts a conversation, uses the server's summarization prompt unless `instructions` are given. Given instructions replace that prompt for the request that carries them.
- Flag any path that can pass an empty or whitespace-only `instructions` value, because such a value counts as absent.

**Resumption errors**
- Verify that error handling spells all five `error_code` values of the resumption error details objects exactly:
  - `resumption_token_required`
  - `resumption_token_invalid`
  - `resumption_token_unusable`
  - `resumption_token_check_unavailable`
  - `resumption_request_changed`